**Q: Can someone give me one complete `docker run` for the MCP Inspector that remembers my servers and keeps saved secrets encrypted?**

This command does both, assuming you have already generated a key at `~/.config/mcp-inspector/secret-key`:

```bash
docker run --rm -p 127.0.0.1:6274:6274 \
  -v mcp-inspector-data:/home/node/.mcp-inspector \
  -v "$HOME/.config/mcp-inspector/secret-key:/run/secrets/mcp_inspector_secret_key:ro" \
  -e MCP_INSPECTOR_SECRET_KEY_FILE=/run/secrets/mcp_inspector_secret_key \
  ghcr.io/modelcontextprotocol/inspector
```

The first `-v` persists the server list, OAuth state and secrets in a named volume. The second mounts your key file read-only, and `MCP_INSPECTOR_SECRET_KEY_FILE` tells the MCP Inspector where to find it. Leave the `127.0.0.1:` prefix in place so the port stays on loopback, and use the same key each run. If the key file is missing, unreadable or empty, the Inspector refuses to read or write the secrets file.